**RBAC Group Default Claude Code Managed Settings (Claude beta API)**

The default Claude Code managed settings are the ones given, in `rbac_groups` mode, to members who belong to no RBAC Group listed in `rbac_group_order`. The Claude beta API reads them with Get RBAC Group Default Claude Code Managed Settings and writes them with Update RBAC Group Default Claude Code Managed Settings, which sets or replaces them, or clears them with `null`.

```
GET  /v1/organizations/claude_code/managed_settings/rbac_group_default
POST /v1/organizations/claude_code/managed_settings/rbac_group_default
```